**Q: "ZDR for Claude Code on Claude Enterprise" sounds like a long name for our API's Legacy ZDR. Same thing?**

No, these are two different offerings. Legacy zero data retention (Legacy ZDR) is an arrangement for the Claude API, and it reaches Claude Code when developers use pay-as-you-go API keys from a Commercial organization that has the arrangement.

ZDR for Claude Code on Claude Enterprise is the separate offering for Claude Code used through Claude Enterprise. It covers an organization only when Anthropic has enabled it for that organization, so being on Claude Enterprise does not by itself provide coverage. Enablement is per organization, and Claude Enterprise customers can find how to request it at https://code.claude.com/docs/en/zero-data-retention.